To change whether members of a Claude Team or Enterprise organization get a particular plugin, an Owner first finds the plugin in **Organization settings**, either on the **Plugins** page or on the **Inventory** tab of **Plugins & skills**. The menu at the end of its row leads to four availability choices: **Required**, **Installed by default**, **Available to install**, and **Not available**. The menu may instead use **Added by default** for **Installed by default** and **Available** for **Available to install**. The entry in the row menu that opens these choices is named **Default access**.